The SEC Filings Data Extraction Reference, from the 3-statement-model skill in Anthropic's anthropics/financial-services repository, says a model's supporting schedules come from the Notes to Financial Statements in a 10-K or 10-Q. The Debt note gives the maturity schedule, interest rates and covenants. The Property, Plant & Equipment (PP&E) note gives gross PP&E, accumulated depreciation and useful lives. Segment breakdowns and geographic splits come from the Revenue note, and operating versus finance lease obligations come from the Leases note.